# Sorting a Claude Agent SDK error by its message

The Claude Agent SDK, in both Python and TypeScript, works through the Claude Code CLI. The wording of a failure usually tells you which part of that arrangement to investigate. Work through these questions in order.

**Is it one of the core SDK errors?** This group consists of `CLINotFoundError`, `CLIConnectionError`, `ProcessError`, `Claude Code process exited with code N`, `Claude Code returned an error result`, `CLIJSONDecodeError`, and a `structured_output` value that is `None`. These symptoms are spread over four problem areas: CLI startup, CLI process exit, large tool calls and results, and structured outputs.

**Does it mention an abort or the prompt stream?** Treat `Operation aborted`, `Claude Code process aborted by user` and `Prompt stream failed; closing stdin` as streaming input problems. One symptom in this area produces no message at all. In Python, a `query()` loop can stop before all of your messages are answered without raising an exception.

**Does it involve checkpoints or rewinding?** `No file checkpoint found`, `File rewinding is not enabled` and `ProcessTransport is not ready for writing` belong to the file checkpointing feature. The last of these doesn't mention checkpoints, so it is easy to misfile. Checkpointing options that aren't recognized and user messages that have no UUIDs belong to the same feature.

**Is it a TypeScript complaint about an option?** When the TypeScript SDK reports `option can't be sent to Claude Code`, the message names the offending option. Find that option in your `Options` and correct it.